Accenture's view, quoted in Anthropic's 2026 State of AI Agents report, was that "2026 will separate enterprises that deployed AI agents from those that transformed around them." The firm held that technology does not set the ceiling on return on investment (ROI). That ceiling is set instead by an organization's willingness to redistribute authority, redesign workflows and trust intelligent systems with consequential decisions.